Grafana Assistant works through specialized tools. With them, the Claude-powered assistant from Grafana Labs queries metrics, navigates between Grafana views and fixes problematic panels. It also adjusts visual elements, such as color schemes, across multiple panels simultaneously. Anthropic's customer case study on Grafana lists these four uses of the assistant's tools.